**`anthropic-cmek-client-us` and account `915198916910`**

`anthropic-cmek-client-us` is an IAM role in AWS account `915198916910`. The workspace-limited `AllowAnthropicCMEKCrypto` statement, part of the AWS KMS key policy for an Anthropic customer-managed encryption key (CMEK), names it as principal:

```json
"Principal": {
  "AWS": "arn:aws:iam::915198916910:role/anthropic-cmek-client-us"
}
```

That statement allows the role `kms:Encrypt` and `kms:Decrypt`, subject to conditions on the organization ID and on the compartment IDs of listed workspaces.